A theater box-office chatbot company has one client to flag today and no script for it. The operations manager checked that client against Anthropic's file a while back, and a newer edition has come out since.

The Claude Console handles this for Enterprise Frontier Safeguards (EFS). Signed in as an Organization Admin, she opens the User profiles page at platform.claude.com/user-profiles. If the client has no profile yet, she follows **Add user profile**. If one exists, she opens it and turns on **EFS eligible**.

One field needs attention. **Eligibility list version** has the newest version preselected, and her match was made against an older one, so she selects the older version. If a control doesn't appear, she follows the fixes for missing controls. Afterward she stores the user profile ID with the client's record.